A maintainer of an open-source library saved a preferred compaction size to his claude.ai account. The Claude Code cloud sessions he opens by hand respect it, yet his weekly cloud scheduled task clearly doesn't.

The difference comes from the session type. The saved size is the auto-compact window, which is how full the context window gets before Claude Code compacts, stored on the account with `/autocompact`.

Most cloud sessions that a person starts, for example from claude.ai/code, use that size. An override can replace it, such as a window in the repository's `.claude/settings.json` or a `CLAUDE_CODE_AUTO_COMPACT_WINDOW` variable in the cloud environment.

Three kinds of session never read the account's size: project threads, cloud scheduled tasks and self-hosted sessions. His weekly job belongs to the second kind. If a session started by hand ever ignores the size, he should look for an override in those two places.